# Comparing the component types of a Claude Cowork plugin

Claude Cowork, a desktop app for knowledge work, shares its plugin schema with Claude Code's plugin system. Anthropic's create-cowork-plugin skill describes how each component type is stored and comments on how much use several of them get in Cowork.

| Component | Location | Format | Skill's note | `plugin.json` key for a custom path |
| --- | --- | --- | --- | --- |
| Skills | `skills/*/SKILL.md` | Markdown + YAML frontmatter | Usually the most useful | None shown |
| MCP servers | `.mcp.json` | JSON | None | `mcpServers` |
| Agents | `agents/*.md` | Markdown + YAML frontmatter | Uncommonly used in Cowork | `agents` |
| Hooks | `hooks/hooks.json` | JSON | Rarely used in Cowork | `hooks` |
| Commands | `commands/*.md` | Markdown + YAML frontmatter | Legacy | `commands` |

The keys in the last column go in the plugin manifest, `plugin.json`. A path given there adds to auto-discovery rather than replacing it, and `agents` can take an array such as `["./agents", "./specialized-agents"]`. Full schemas for each type are kept in the skill's `references/component-schemas.md`.

**Skills versus commands.** These two share a file format, and the Cowork UI shows both under a single "Skills" concept. They differ in structure. A legacy command is a single `.md` file for a slash command, whereas a skill is a subdirectory whose `references/` folder supports progressive disclosure. Commands still work, yet the create-cowork-plugin skill tells Claude to scaffold new plugins with `skills/*/SKILL.md` and not to create `commands/` unless the user explicitly needs the legacy single-file format.